**What does a Skill for Claude physically consist of, and how much of it is in context on an ordinary request?**

A Skill is a folder containing a `SKILL.md` file. Skills hold task-specific instructions that Claude should load only when they are relevant, which makes them a way to scale the instruction set of an agent built on the Claude API.

Loading happens in two stages. By default, the skill's description sits in context. Claude reads the full `SKILL.md` when the task calls for it.

Suppose you write one skill on drafting release notes and another on triaging bug reports. Both descriptions are in context by default, but the complete triage instructions are read when a triage task comes up.